**"Publish to org" isn't on my Claude plugin. Bug?**

*I made the plugin myself and we have an Enterprise plan, so I thought the button was always there.*

The plan alone doesn't guarantee it. An Owner chooses a **Publishing** setting for each Team or Enterprise organization, and it controls whether members can put plugins in the organization's library. When that setting is **Off**, the organization doesn't accept plugins from members, and **Publish to org** doesn't appear on your plugin. A missing button is the expected behavior in that case. The other two values, **Requires review** and **Open**, are the ones that let members submit or publish.